**Update User Profile**

Update User Profile is the endpoint in Anthropic's beta User Profiles API that changes the details of an existing user profile, the record of an end customer that a platform has registered. It uses the `POST` method, with the profile's ID in the path:

```
POST /v1/user_profiles/{user_profile_id}
```

Only the fields included in the request are changed. Any field that the caller does not send is left as it is.